**I assumed `page=2` would give me the second batch of memory stores. Is `page` not a page number?**

It is a token, not a number. With the Claude API's beta List Memory Stores endpoint (`GET /v1/memory_stores`), you get the first page by leaving `page` out entirely. The response includes a `next_page` string, such as `page_MjAyNS0wNS0xNFQwMDowMDowMFo=`, and you pass that value as the `page` query parameter to fetch the following batch.

The loop goes like this:

1. Request with no `page` parameter.
2. Read `next_page` from the response.
3. If it is a string, request again with `page` set to it.
4. If it is `null`, stop, because there are no more results.